In datapack-builder, the Excel data pack skill of Anthropic's Investment Banking plugin, fill colors (cell backgrounds) are optional, and the default is white or no fill. When a user requests colors or professional formatting, a standard scheme applies. Section headers get dark blue (RGB 68,114,196) with white text. Sub-headers and column headers get light blue (RGB 217,225,242) with black text. Input cells get light green/cream (RGB 226,239,218) with blue text, and calculated cells have a white background with black text. Users can override the scheme by specifying custom brand colors.